The Fast Decision Tree is step 7 of the Zoom Apps SDK 5-Minute Preflight Runbook, part of the partner-built Zoom plugin in anthropics/knowledge-work-plugins. It maps three symptoms of a failing Zoom App to the places to look:

- **Blank panel:** the domain allowlist, HTTPS or CSP headers.
- **API unavailable:** the wrong running context, or a capability that was not granted.
- **OAuth loop or failure:** a redirect, state or scope mismatch.